**Q: With automatic prompt caching on the Messages API, what exactly gets saved each turn? Does the whole chat get rewritten to the cache every time?**

It doesn't, as long as caching is working. Automatic caching, which you enable by passing `cache_control` at the top level of the request, puts the cache marker at the end of each request. In a chat, that is the end of the user's newest message, so the API caches everything up to and including that message.

Each request then reads the earlier turns from the cache and writes only the new ones. Suppose a user shares a paper on turn one. On turn two, the messages from that first request are read from the cache, while Claude's reply and the user's new question are written to it.